**Q: What is Elation Health, and who actually uses it?**

Elation Health is a clinical electronic health record (EHR) and billing platform built for primary care. Anthropic's customer story about the company puts its reach at more than 46,000 clinical users, who care for 24 million patients across 50 states. Elation delivers AI-native solutions for three kinds of customer: independent practices, direct primary care and concierge clinics, and primary-care-led enterprises. The company appears among Anthropic's customers because Claude Haiku 4.5 powers Clinical Insights, the Elation feature that summarizes a patient's chart for clinicians inside the EHR.